**What obligations do I take on for the name and email I get from Sign in with Claude?**

Section 2 of Anthropic's [Linked Identity Terms](https://www.anthropic.com/legal/linked-identity-terms) covers this information, which it calls Sign-In Data; name and email address are examples. An app that uses Sign in with Claude (beta) must maintain a privacy policy that covers it. Show the user that policy, along with your own terms, before you create their account.

There is also a deletion duty. You must delete Sign-In Data within 30 days after the user's account with you closes, or when the user requests it. The exception is data that the law requires you to keep.